Shift rosters for a food bank live behind an MCP server, a remote service exposing tools. The charity's Go developer has declared that server in the request and is now stuck on the tool list, wondering whether to describe every remote function by hand.

One entry represents the server's tools. With the MCP connector (beta) on the Claude API, the Go SDK takes a toolset in `Tools`, which is a `[]anthropic.BetaToolUnionParam`:

```go
Tools: []anthropic.BetaToolUnionParam{
    {OfMCPToolset: &anthropic.BetaMCPToolsetParam{MCPServerName: "my-server"}},
},
```

`MCPServerName` must name the same server as the request's `MCPServers` entry, since the connector needs both halves. The toolset can carry two more fields: `DefaultConfig`, the default setting for its tools, and `Configs`, a map of per-tool settings keyed by tool name. The call is `client.Beta.Messages.New` with `anthropic.AnthropicBetaMCPClient2025_11_20` in `Betas`.